**Q: My scaffolded commerce-agents project has a flow sitting in `skills/_staged/`. My understanding is that the agent can't see it there. Correct?**

Correct. The loader reads `skills/<flow>/SKILL.md` and does not read `skills/_staged/<flow>/`, where a scaffolded project parks its unindexed flows. The `/add-commerce-flow` command in the commerce-builder plugin handles this by moving that directory up one level.

In the general case, the command copies `shopping-agent/skills/<flow>/` or `merchant-agent/skills/<flow>/` from the anthropics/commerce-agents reference into your skills directory unchanged. A copy already in either place is compared with the reference instead. Be aware that indexing the flow changes the static prompt; the commerce-prompt-caching skill explains what that costs and when to do it.